**Do I need restart logic for sessions where the server rejects a risky command?**

No restart is needed. When the `auto` permission policy in Claude Managed Agents (beta) evaluates a call as high-risk, it denies that call and the session keeps running. The agent receives an error tool result with `is_error` set to `true` and this content, with the tool's name filled in:

```
Permission to use {tool_name} has been denied.
```

For `bash`, the text reads `Permission to use bash has been denied.`

Don't build an override path either. Your client cannot reverse a high-risk denial, which makes it different from a call that `auto` pauses for your approval when the server reaches no determination. The `is_error` field is `isError` in the Java and PHP SDKs and `IsError` in C# and Go.